`client.beta().organization().external_storage()` is a beta resource of the Anthropic Rust SDK for an organization's external storage entries. Its `create(ExternalStorageCreateParams)` method calls `POST /v1/organizations/external_storage`. On `/v1/organizations/external_storage/{external_storage_id}`, `retrieve(ExternalStorageRetrieveParams)` uses GET and `update(ExternalStorageUpdateParams)` uses POST. Those three return `BetaExternalStorage`. `list(ExternalStorageListParams)` calls `GET /v1/organizations/external_storage` and returns `Page<BetaExternalStorage>`.

```rust
// params is an ExternalStorageCreateParams; returns BetaExternalStorage
client.beta().organization().external_storage().create(params).await
```